Fixing `repository_not_available` in the Claude Tag API (beta, offered only to Claude Enterprise organizations) begins with `error.details.repositories`, which lists the added repository entries that caused the `400`. Each listed entry names nothing that Claude's GitHub App reaches in a connected GitHub organization. Take the entries one at a time and check each against the GitHub organization's connection in claude.ai and against the installation of Claude's GitHub App.